**Prefix check: models affected and how to pass it**

The prefix check applies to Claude models with preserved thinking: Claude Fable 5.1 and 5.2, Mythos 5.1 and 5.2, Opus 5.5 and 5.6, Sonnet 5.5 and 5.6, and Haiku 5.5. A change to the system prompt, the tools, or an earlier message can make the thinking after it invalid, in which case the request fails the check and can get a 400 error. To pass, leave sent content as it was, put updates at the end, and retain them on later requests.